Every Monday, Priya opens her payments service on github.com to find half a dozen dependency updates from `renovate[bot]`, several with red checks that she repairs by hand. PR Steward fits this chore. It's the Claude feature that pushes commits to pull requests and attempts to fix failing checks, and it can work on pull requests that another service's bot opens.

After adding branch rules and turning on PR Steward for the repository, she takes four steps:

1. List the bot in `.claude/skills/steward/SKILL.md` on the default branch.
2. Set **Steward** to **On** or **On (including drafts)** for the repository.
3. Check the **Runs for** setting.
4. Test on one of the bot's pull requests.

Steps 2 and 3 require the Owner role or the Claude Ship Admin permission in her Claude organization. She should list a bot only if she trusts it like a teammate with write access.